Anthropic's "Zero Trust for AI agents" article (May 27, 2026) says that AI acceleration "matters twice" for any organization deploying agents. First, the infrastructure that the agents run on is exposed to AI-accelerated offense, just like the rest of the organization's estate. Second, the agents themselves introduce autonomy: they interpret goals, select tools, and execute multi-step operations.